In a language-tutoring app, a learner taps "answer only in Spanish" forty turns into a lesson. The app rewrites its top-level system prompt, and the Claude API has to process the lesson again, because altered system prompt content invalidates both the system cache and the messages cache.

A mid-conversation system message delivers the new instruction without that loss. Keep the original system prompt as it is and append this to `messages[]`:

```json
{"role": "system", "content": "Reply only in Spanish from now on."}
```

Prompt caching is a prefix match, and the message lands after the cached prefix, so the earlier turns remain readable from cache.

No beta header is required. Supported models are Claude Opus 5, 5.6, 5.5 and 4.8; Claude Fable 5, 5.1 and 5.2; Claude Mythos 5, 5.1 and 5.2; Claude Sonnet 5.6 and 5.5; and Claude Haiku 5.5.